**Q: I just cloned anthropics/claude-cookbooks and want to try Claude Managed Agents. Where do I begin?**

Set `ANTHROPIC_API_KEY` in your environment, open `data_analyst_agent.ipynb` from the `managed_agents` directory in Jupyter, and run its cells from top to bottom. Claude Managed Agents is Anthropic's hosted runtime for stateful, tool-using agents, and this notebook makes the pieces concrete. It builds an analyst that uses pandas and plotly to turn a CSV into a narrative HTML report. While working through it, you configure an environment and an agent, mount a dataset, stream the run, and retrieve the artifacts that the agent generates.